# How the model picker is filled in Claude Desktop on 3P

In Claude Desktop on third-party (3P) with an LLM gateway, two inputs matter for the model picker. The first is discovery, in which the gateway answers `GET /v1/models` with the model IDs it offers. The second is `inferenceModels`, a list of model entries in the app's configuration. An administrator facing an empty picker, or one that lacks some models, should inspect both.

The list serves as the fallback. When `/v1/models` is unreachable or returns an error, the picker uses `inferenceModels` instead. An empty list at that moment gives an empty picker.

Each entry has a `name`, and that name decides whether `supports1m` does anything. The setting takes effect only when the entry's `name` matches the model ID that the picker uses. An entry named with a bare alias such as `sonnet` finds no match while discovery returns full model IDs, and the 1M context window entry is then missing from the picker. The correction is to set `supports1m` on an entry whose `name` is the exact ID returned by the gateway's `/v1/models` endpoint.

A missing label doesn't always point to a mismatch. With `prefer1m` or `modelPrefer1mContext` set, a model whose `name` matches is listed once, and that single entry carries no **1M context window** label. An administrator should check for these two settings before concluding that the `name` is wrong.